**Q: During setup with Claude for Manufacturing, one of our systems showed as not connected. My manager wants to know whether the plugin even tried to connect it. What should I tell her?**

Tell her it did not, and that this is intended. The plugin's `known-systems.md` reference states that "Connector auth is always owner-initiated," meaning that authenticating a connector is left to its owner. According to that file, the plugin never attempts a connection on anyone's behalf.

The question "did you try connecting it?" therefore has a single answer: no, followed by the steps for the person who can make the connection. For the four supported connectors (Microsoft 365, Oracle NetSuite, Infor M3 and Autodesk Fusion), Claude is told to quote those steps exactly from the setup table in that file.